Before setting up a new engagement, a junior associate named Callum wants to gather everything he will be asked so that he can finish in one sitting. His firm uses the ai-governance-legal plugin from Anthropic's claude-for-legal repository, where this command creates a matter workspace under a short name called a slug and runs an intake interview:

```
/ai-governance-legal:matter-workspace new <slug>
```

The interview collects seven items. It asks for the client, meaning the party represented, or the internal business unit if in-house. It asks for the counterparty, and there may be several. Matter type and confidentiality level follow. Key facts take 2–5 sentences on what the matter is about, who the stakeholders are and what is at stake. Then come matter-specific overrides to the practice playbook, for example "client requires 24-month LoL cap not 12". The final item is the slugs of any related matters.